**`state: disabled` and two endpoint rules**

`state` set to `disabled` relates differently to two rules for Claude API organization webhook endpoints (beta header `webhooks-2026-10-07`). For the cap of 32 endpoints per organization, it changes nothing: a disabled endpoint still counts toward the total, so disabling one frees no slot. The rule on duplicate addresses is stated for enabled endpoints, meaning that two enabled organization webhook endpoints in your organization can't share a `url`.